Jamal, an administrator, finds that the key his gateway uses to check incoming MCP event POSTs was pasted into a team chat. He wants it replaced without losing events already on their way.

Secret rotation in the MCP Events extension (SEP-3415, created 2026-10-05, status Final) is driven by the client; there is no server-initiated rotation. Jamal's client supplies a new `delivery.secret` on a refresh call to `events/subscribe`, and the idempotent upsert replaces the stored secret.

The server SHOULD then sign with both old and new secrets for a short grace window, so in-flight deliveries verify under either. During rotation, the `webhook-signature` header MAY hold several space-delimited signatures:

```
v1,<sigA> v1,<sigB>
```

The receiver accepts the delivery if any one of them verifies, so Jamal should confirm that his gateway tries each signature instead of treating the header as a single value.